Dreaming gained API support in Anthropic's command-line tool on 2026-07-10, in `ant` CLI 1.17.0. Eight days earlier, on 2026-07-02, release 1.16.0 of the anthropics/anthropic-cli project had added a beta header for agent memory. That header's exact value is `agent-memory-2026-07-22`, and it was the only feature listed for 1.16.0.